**Confirming the model and effort of a running subagent**

Several sources can decide a Claude Code subagent's model, including its definition's `model` field and the `CLAUDE_CODE_SUBAGENT_MODEL` environment variable. To see which model was actually chosen, look at the subagent's row after running `/tasks`. On v2.1.242 or later of Claude Code, the row carries the model name, plus the effort level if one has been set for that particular subagent.